A Claude Cowork plugin that writes `~~chat` or `~~project tracker` in place of a product name has to say what those markers mean: any tool the user has connected for that category. In the template from Anthropic's create-cowork-plugin skill, Slack, Microsoft Teams and Discord are the options for `~~chat`, while Linear, Asana and Jira are the options for `~~project tracker`. The explanation and its table of category, placeholder and options go in a root-level file named `CONNECTORS.md`.